Claude Managed Agents, Anthropic's hosted agent harness, is in beta and is enabled by default for all API accounts. Its requests need this header, which the SDK sets automatically:

```
anthropic-beta: managed-agents-2026-04-01
```

The `/v1/memory_stores…` endpoints are the exception. There the docs send `agent-memory-2026-07-22` in place of the usual value. The two values must never go on the same call, because sending both returns a 400.